The brief-section-drafter skill in Anthropic's claude-for-legal repository (litigation-legal plugin) tells non-lawyers who need a licensed attorney, solicitor, barrister or other authorised legal professional that their professional regulator's referral service is the fastest starting point. It names the state bar in the US, the SRA or Bar Standards Board in England & Wales, and the Law Society in Scotland, Northern Ireland, Ireland, Canada or Australia. Elsewhere, it points to the jurisdiction's equivalent. The advice appears in the message Claude gives before a brief is filed.